# Extracting fetched page text from a stored Claude API conversation

An application may want to list every URL that Claude fetched with the web fetch server tool, next to the text that came back. The function below does this for a conversation stored as plain JSON, in Python.

For a plain-text page, a `web_fetch_tool_result` block has two levels of `content`. The outer one has type `web_fetch_result` and holds the `url`. The inner one is a `document` whose `source` has `type: "text"`, `media_type: "text/plain"` and the page text in `data`.

```python
def fetched_pages(messages):
    calls, pages = {}, []
    for message in messages:
        if isinstance(message["content"], str):
            continue
        for block in message["content"]:
            if block["type"] == "server_tool_use":
                calls[block["id"]] = block["input"]
            elif block["type"] == "web_fetch_tool_result":
                result = block["content"]
                if result["type"] == "web_fetch_result":
                    text = result["content"]["source"]["data"]
                    pages.append((calls[block["tool_use_id"]], result["url"], text))
    return pages
```

The `calls` dictionary lives outside the message loop for a reason. When Claude calls `web_fetch` directly in the same parallel group as a client tool (one that your code runs), the API holds the fetch until your `tool_result` blocks arrive. The result then appears as the first block of the following response, before Claude's new text. That response does not repeat the `server_tool_use` block, so looking at the neighboring block finds nothing. Matching `tool_use_id` against the earlier `id` works across responses.

The lookup succeeds because the history is complete. You accumulate a mixed exchange like any other tool-use exchange: the first response as an `assistant` message, the `tool_result` blocks as a `user` message, and the next response as a second `assistant` message. Later requests send all three in that order.